**Where a Zoom App learns its token lifetime and scope**

The number 3600 is the lifetime in seconds that a Zoom App reads from the `expires_in` field after exchanging an authorization code. Four other fields arrive alongside it: `access_token`, `refresh_token`, `token_type` with the value "bearer", and `scope`, for instance `zoomapp:inmeeting`. These five make up the JSON response of `POST https://zoom.us/oauth/token`, the Zoom OAuth token endpoint, as documented for Zoom Apps in the OAuth reference of the partner-built Zoom plugin in Anthropic's knowledge-work-plugins repository.